**Acting on queued events in a Managed Agents session, with one exception**

Most events in a Claude Managed Agents stream can be acted on while still queued, and the Python reference tool loop (beta; Python 3.11+, `anthropic` 2.19.0+) does so. A queued `user.message`, for instance, marks the turn as unfinished at once. Confirmations are different: the server may yet discard a queued `user.tool_confirmation`, so the loop waits for the processed version before treating a call as allowed or denied. An event's ID is also remembered as seen only after processing. The field that the loop reads for both rules is `processed_at`.